A reader of an AI use case triage should find, in one to three sentences, why the result came out as it did. A refusal is explained by the red line or policy position behind it, a conditional result by the origin of the risk its conditions are meant to manage, and an approval by the features that make the use safe. These are the instructions Claude is given for the Reasoning field in the output of use-case-triage, a skill in the ai-governance-legal plugin of the anthropics/claude-for-legal repository.